**Car wash bookings with undecided customers**

Some customers of a car wash chain give no licence plate and haven't picked a package. The chain's booking bot, on Claude Sonnet 5.6, should record those fields as null, and the developer's habit from OpenAPI is to write `nullable`.

In structured outputs, the Claude API capability that holds output to a JSON schema, `nullable` returns a 400 on Claude Sonnet 5.6 and Claude Opus 5.6 because it isn't a JSON Schema keyword. For a plain field the replacement is a type list. Next to `enum`, `const` or `allOf`, the replacement is `anyOf` with `{"type": "null"}`. The plate uses the first form, and the package, a fixed set of choices, uses the second:

```json
{
  "type": "object",
  "properties": {
    "plate": {"type": ["string", "null"]},
    "package": {
      "anyOf": [
        {"type": "string", "enum": ["basic", "wax", "full"]},
        {"type": "null"}
      ]
    }
  },
  "required": ["plate", "package"],
  "additionalProperties": false
}
```